Before cross-system integration, every dataset gets a label for the technology that produced it, plus within-system batch labels such as sample. The labeled datasets are then joined with scanpy's `sc.concat`, and a copy of the raw counts goes into a layer.

```python
adata1.obs["system"] = "10x"
adata2.obs["system"] = "Smart-seq2"
adata = sc.concat([adata1, adata2])
adata.layers["counts"] = adata.X.copy()
```

These operations make up the data preparation step that opens the sysVI (System Variational Inference) workflow in the bio-research plugin's scvi-tools skill.